**Q: Claude Code timed out on a non-streaming request, re-sent it, timed out again, and kept repeating. Why doesn't retrying help, and how do I make it fail sooner?**

A response from Claude that takes longer than the timeout to generate will time out again on every re-send, so those extra attempts only add waiting. Limit them with `CLAUDE_CODE_NONSTREAMING_TIMEOUT_RETRIES`, which caps the re-sends of a non-streaming request that times out. When the limit is reached, the request fails. A low number such as `0` gets you the failure sooner:

```bash
export CLAUDE_CODE_NONSTREAMING_TIMEOUT_RETRIES=0
```

The variable is unset by default and requires Claude Code v2.1.285 or later.